**Binder Gauntlet: when and where to install the tools**

The Binder Gauntlet guide, which covers de novo miniprotein binder design with Claude Code, says that the design and prediction tools must be installed before the session starts. On Route A, the single GPU machine, they go on the machine itself. On Route B, the Kubernetes or Slurm cluster path, they go in the container image that the jobs use. Each tool is to be installed from its own repository, and its licence is to be checked against the organisation's policy.